An External Key is held by a key management service, and an endpoint in the Claude API beta may not take that service. In that case the call is refused with HTTP 400, and the message identifies both the field and the service the endpoint accepts. The beta reference names this error `external_key_provider_mismatch`, with details typed as `BetaExternalKeyProviderMismatchErrorDetails`.